**Q: Of the Chain 5 timestamps in claude-for-manufacturing, I'd guess the middle one is the one to guard most carefully. Does the contract agree?**

It does. The supplier-caused flag contract says that `determination_made_at`, stamped by `root-cause-capa` when the flag is raised, is the field most likely to be dropped and the one that cannot be recovered. The other two stamps, `escape_detected_at` and `rfq_issued_at`, bracket the window and are obvious. The middle stamp is what separates investigation time from handoff time. Without it, the two segments collapse into a single number. The handoff segment, which is the dead time that Chain 5 eliminates according to the contract, then becomes invisible behind an investigation that legitimately takes weeks.